"I have one afternoon, I want a three-line answer, and I only care about the summarizing step." That is how the maintainer of a city-council minutes digest, built on the Claude API, describes her limits. She worries that a guided process will drag her through a full audit.

The `/claude-api latency-optimize` workflow in the claude-api skill leaves those matters to her. She decides which changes get examined, how deep the work goes, how often it checks in, what form the answer takes and when it stops. Only six ground rules are fixed, because they protect the result. They cover proof of a win, same-run comparison, honest null results, approvals, freshly fetched facts, and reporting seconds, quality and cost together. Where she leaves a preference unstated, the workflow does the sensible thing, says what it assumed and carries on.